**Q: We'd like looser Claude Desktop settings for our engineering pilot and tighter ones for everybody else. Do I have to rebuild the config from scratch each time?**

No. Claude Desktop's configuration window can hold several named configurations. The picker in its top-right lets you create, duplicate, and switch between them, so you might duplicate the permissive pilot configuration and restrict the copy for the broader rollout. Per-region profiles that point at different inference endpoints work the same way. **Apply Changes** and **Export** act on whichever configuration is selected. In your MDM, scope each exported profile to its device or user group. On macOS, give each Mac one machine profile and scope by device group; on Windows, user policy (`HKCU`) is ignored when machine policy (`HKLM`) is present.